A cleanup bot at a comic-book inventory startup flags permissions that look unused, and it has just flagged Anthropic's access to a Google Cloud bucket that stopped receiving files. The developer is one click from approving the removal.

Hold the approval. The bucket is customer-owned storage for Enterprise Frontier Safeguards (EFS, in beta), where the startup's Claude workspaces kept their Sealed Safety Data. Anthropic needs its access even after the last write, to read what's stored and to delete what has expired.

Do three things before removing anything:

1. Stop any pipeline that applies the Terraform setup file, since a `terraform apply` creates Anthropic's grants again.
2. Talk to the Anthropic account team.
3. Wait for their confirmation that Anthropic has stopped using the bucket.

With that confirmation in hand, remove only Anthropic's grants, using the values from your last apply.